Lukas writes all his tooling in shell and wants each Claude Code session to keep its own scratch file of git results for the bar at the bottom of the screen. His question is how to get a per-session path in a few lines of Bash.

The Claude Code status line passes JSON session data to his script on stdin, so the path can be built from that input:

```bash
#!/bin/bash
input=$(cat)

SESSION_ID=$(echo "$input" | jq -r '.session_id')
CACHE_FILE="/tmp/statusline-git-cache-$SESSION_ID"
```

The line `input=$(cat)` captures all of stdin. The `jq -r '.session_id'` filter extracts the session ID, and the last line appends it to a fixed prefix under `/tmp`. Because `session_id` is stable for the lifetime of a session and unique per session, repeated runs in one session share a file, while other sessions get their own.